**One of my MCP tools returns audio. My plan was to skip those blocks before sending the result to Claude. Any reason not to?**

Replace them instead of skipping them. The Python "Build an MCP client" tutorial turns any tool result content that the model can't take, such as audio, into a placeholder text block. That way the model knows something was in the result, which it wouldn't if the block vanished.

The conversion loop handles text, supported images and text resources, and every other block gets this treatment:

```python
content.append({"type": "text", "text": f"[unsupported result type: {block.type}]"})
```

Here `block` is an item from the MCP `CallToolResult`'s `content`, and the `content` list collects the Messages API blocks that go into the `tool_result` sent to Claude.